Marta, a developer at a bicycle retailer, checks her help bot by reading a few answers each week and deciding whether they feel right. She wants a pass or fail result she can count.

The end-to-end evaluation in the Claude Cookbook guide "Retrieval augmented generation" (published July 2, 2024) fits. A second model acts as a judge: it compares the system's Generated Answer with a reference Correct Answer. The recorded run used Claude 3 Haiku for generation and Claude 3.5 Sonnet as judge. Each verdict arrives as XML:

```xml
<content>
<explanation>The Generated Answer is correct. ...</explanation>
<is_correct>true</is_correct>
</content>
```

Marta can tally the `<is_correct>` values, which are true or false, to get an accuracy figure, and read `<explanation>` to learn why an answer failed. The guide warns that absolute scores will differ on current models.